The change, call, and undo cycle is the procedure for each configuration test of a Keycloak realm that accepts workload authorization grants from a self-hosted Claude Managed Agents deployment. The administrator makes one test change, such as removing a role from the test agent's user. The test agent then calls a tool, and the administrator reverses the change. A final check closes the cycle: with the original setting back in place, that same call has to work.